# Two output ceilings: 128,000 and 300,000 tokens

Every request to Claude sets `max_tokens`, the most output tokens the response may contain. In the Message Batches API, which processes groups of Messages requests asynchronously, that value is normally capped at 128,000. A beta feature called extended output lifts the cap to 300,000 for requests sent with the beta header `output-300k-2026-03-24`. The parameter's spelling depends on the SDK language: Java and PHP use `maxTokens`, while C# and Go use `MaxTokens`.

The higher ceiling exists for work that must come back as one long single-turn response. A book-length draft, a set of technical documentation, an exhaustive data extraction, a large code scaffold and a long reasoning chain are all typical cases.

Two conditions limit where the feature applies. First, only the Message Batches API offers it, so a synchronous Messages API call cannot reach 300,000 tokens this way. Second, the model must be one with a batches ceiling listed in the output limits table. Claude Opus 5.5 can be asked for extended output. Claude Opus 5.6 and Claude Sonnet 5.6 cannot go past 128,000 output tokens: a batch request above that figure fails on those two models whether or not the header is present. The failure can be slow to show, because the error might surface only when the batch ends.

Length costs time. Generating one response of 300,000 tokens can take more than an hour, and that time has to fit inside the 24-hour processing window of the batch, so large jobs should be planned with the window in mind. Billing is unchanged, since extended output is charged at standard batch pricing.